Two pages should be open side by side while an admin sets up Claude single sign-on with PingOne or PingFederate. One is the Ping admin console. The other is reached at platform.claude.com/settings/identity for a Console organization, or at claude.ai/admin-settings/identity for a Team or Enterprise plan, where the admin starts the WorkOS SSO setup flow.